"Exempt the tunnel client" is the choice that removes `elm.relay.anthropic.com` and `maple.relay.anthropic.com` from interception on a TLS-intercepting forward proxy serving a Claude Enterprise MCP tunnel. Scope matters when you write it. Tie the exemption to the tunnel stack's egress addresses alone. With that limit, other machines stay covered by inspection and by Tenant Restrictions, Anthropic's network-level access control.